**Q: My long conversations fill up with stale tool output. A colleague says context editing clears that on the server, so the trimming doesn't happen in my client. Is she right?**

She is right about where it happens. Context editing drops old tool results server-side once a conversation gets long. According to the Building blocks workshop README in `anthropics/cwc-workshops`, the feature is in beta under the identifier `context-management-2025-06-27`.

The workshop's `06_memory.py` turns context editing on in the same request as the memory tool. The two work in different places: context editing runs server-side, while the memory tool, which is generally available, is client-side, with your code deciding where the files Claude creates under `/memories` land.